**`BetaMessageNewParams` has a `Compaction` field, so I set it in my tool runner's `Params`. I get an error back. Isn't that how you turn compaction on?**

That field isn't allowed in the `Params` of the Anthropic Go SDK's tool runner. A request with `Compaction` returns a summary block that replaces the messages it covers, and with the param sitting in the runner's `Params`, every request in the loop would compact again. The runner prevents this: the next `NextMessage()` or `NextStreaming()` call clears the param and returns an error.

Use the runner's method, which takes the same config:

```go
runner.CompactBeforeNextTurn(anthropic.BetaCompactionConfigUnionParam{})
```

Remember to include `anthropic.AnthropicBetaCompact2026_09_04` in `Betas`, because the runner doesn't add the `compact-2026-09-04` beta for you.